**Finding out which role gave a Claude Enterprise member a permission**

A member's access in Claude Enterprise can come from several roles at once, so an admin spot-checking it needs the combined picture plus the origin of each piece. One modal shows both: all capabilities, admin permissions and connectors, each tagged "Granted by" with the responsible role. It opens from the "⋮" menu on the member's row in Organization settings > Members, through the entry called "View effective role." For a whole group, start from Organization settings > Groups instead.